"Quick, normal or thorough?" asks a dropdown in a résumé-feedback tool. Its author, Emeka, maps the three choices to different fixed reasoning allowances and wonders whether Claude Platform has a setting of its own for this on the models he offers.

That setting is effort, and support among extended thinking models varies. (Extended thinking is the deprecated mode that sets a fixed `budget_tokens`.)

| Model | Effort |
| --- | --- |
| Claude Mythos Preview | Yes |
| Claude Opus 4.6 | Yes |
| Claude Sonnet 4.6 | Yes |
| Claude Opus 4.5 | Yes, together with the thinking budget |
| Claude Haiku 4.5 | No |

Emeka can wire the dropdown to effort on the first four models. On Claude Opus 4.5 he keeps `budget_tokens` as well, because that model has no adaptive thinking. On Claude Haiku 4.5 the budget mapping stays, since it supports neither effort nor adaptive thinking.